Which identifiers travel with a model call from self-hosted Claude Managed Agents to the Claude API? In releases after 0.15.0, every such call carries IDs for the session, the agent, and the environment. A leftover attribution setting from an older deployment causes a startup failure on those releases. Look through your configuration for `inference.attribution` and `CMA_INFERENCE__ATTRIBUTION`, and delete whichever you find as part of the upgrade.